**Q: Am I right that the claim chart skill borrows its structure from the corporate tabular review skill?**

Yes. The `/claim-chart` skill in Anthropic's claude-for-legal `litigation-legal` plugin names `corporate-legal:tabular-review` as the underlying pattern for cell-level citation and verification state. In its words, "A claim / element chart is a specialized tabular review." A claim chart maps patent claim elements, and an element chart maps the elements of a civil cause of action or defense. The borrowing is visible in the spreadsheet output, which reuses the tabular review's cell-level citation model, state-based color coding, `Verified` column and schema sheet. Each evidence column has a hidden source column holding the verbatim quote and pin cite, and the `Verified` column stays blank until a reviewer marks it.